A GitHub username, a domain name or a personal detail in a server description can become public when a developer publishes a Model Context Protocol (MCP) server on registry.modelcontextprotocol.io. Other parties may then work with that metadata, as when a subregistry enriches an entry with GitHub stars or scans the code automatically for security problems. The developer consents to this by publishing, and gives up any rights of access, rectification, erasure, restriction or objection that certain jurisdictions might grant over that processing. The governing provision is Privacy and Publicity, in the terms of the preview-stage official MCP Registry.